**I've been building buyout models for a while, and I figured the tax line should link right into the debt schedule. Is that how Anthropic's lbo-model skill wires it?**

It isn't. Anthropic's lbo-model skill says a tax formula in a leveraged buyout (LBO) model should reference only two things: the relevant income line and the tax rate. It names debt schedules as an example of an unrelated section that the tax formula should not reference. The skill raises one more point on tax, which is the treatment of losses. Claude is told to consider whether losses create tax shields or are simply ignored. Tax calculations appear among the patterns the skill flags as frequent sources of trouble in LBO models.